# Questions about downloads and refunds in a Claude Enterprise domain claim

A domain claim is the step by which a Claude Enterprise admin closes personal Claude accounts on the company's email domain, giving each account holder a deadline to choose what happens to their data.

**What if I ignore the deadline?**
Your personal account closes and is deleted together with its data, per Anthropic's data retention practices. A download link arrives by email, except for Claude for Teachers and FERPA-covered accounts. It's valid for 24 hours, possibly for a single use, and opens only when you're signed in to Claude with that same email address. For an expired or broken link, contact Support; an organization Owner may have to do so on your behalf.

**How do I get my data if I choose "Start fresh," the option that moves nothing?**
Either export and download it beforehand under Settings > Privacy in the personal account, or select "Download your data" after choosing. The second route emails a link once the account has closed, again with a 24-hour life and perhaps one use, and again not for Claude for Teachers or FERPA-covered accounts.

**Is the copy complete, and can I load it into the workspace?**
No to both. Artifact files and original uploads are excluded, and the export serves as a personal record that the organization's workspace can't import.

**Do I get money back?**
Pro, Max, and Ultra subscriptions purchased directly from Anthropic end automatically when you pick an option or the deadline passes, and unused time is refunded on a prorated basis. With Google Play, Anthropic requests the cancellation and refund from Google Play, so verify the plan's status there and cancel it if it's still active. Anthropic can't cancel or refund Apple App Store plans.